Priya runs IT for a logistics firm on Claude Enterprise. Last spring she gave one of the company's Plugins a special installation setting for the warehouse team, and now she wants that exception gone so the team is treated like everyone else.

The Claude API's Remove Plugin Installation Setting endpoint, part of the Plugins API, does this. It removes the installation setting that an organization-owned Plugin holds for one target, which is either the whole organization or a single RBAC Group:

```
DELETE /v1/organizations/plugins/{plugin_id}/installation_settings/{target}
```

Priya puts the Plugin's ID in `plugin_id` and the warehouse group's ID in `target`, and she authenticates with an Admin API key that has the `write:plugins` scope. The endpoint is available only to Claude Enterprise organizations, not to Claude Console organizations or those with HIPAA readiness enabled.